# Design Note: How the Claude for Government Setup Wizard Relates to the Admin Portal

The organization setup wizard in Claude for Government is used by organization owners to finish preparing a new organization. This note describes how it fits with the rest of the organization admin portal.

**The structure is a fixed list of five steps.** They run Welcome, Seat tiers, Seats & credits, Products, and Finish. Products carries the label **Optional** in the step list.

**The wizard and the portal pages change the same things.** Whatever an owner changes in the wizard matches what the corresponding admin portal page would change. There is no need to repeat a wizard change on the portal page in order to apply it.

**Product choices can be revised.** The Products step holds the switches for the Claude products that members sign in to. An owner who is undecided during setup, or who changes course afterward, can adjust the same switches from the Config page later.

**The setup banner reflects current state.** The portal's banner, which is the entry point to the wizard, goes away when every required item is complete. Its absence is not permanent, however. Should a required item fall back to incomplete, the banner returns automatically. Suppose an organization finished setup and its banner cleared, and some weeks later a spend cap was set too low. The owner would see the banner in the portal again and could reopen the wizard from it.